**Will a stop sequence cut Claude's JSON wherever the text appears?**

*I have the word END set as a stop sequence on a request that also uses a JSON schema. I assume generation halts the moment Claude writes it, wherever that is.*

Only in some positions. A stop sequence is text that you supply to end generation. With Claude structured outputs, it ends the JSON early only where your schema permits that text. Inside a string value is one such place: END could be part of a free-text field, and the JSON would end there. In a position where the schema doesn't permit the text, it counts as output that doesn't match.

Guard your parser accordingly. Parse JSON output only when `stop_reason` is `end_turn`, because under any other stop reason the output might not match your schema.